**Keeping a new AI policy consistent with current standards**

A new AI policy should align with what a nonprofit has already promised and read like its other documents. Claude learns those commitments and that wording from files the organization provides: the ethics code, the privacy or security policy, donor privacy terms or a donor bill of rights, whistleblower rules, handbook pages on technology, procurement or vendor policies and program descriptions. Claude Academy's "Generate an AI policy" use case treats these uploads as required context and the place to start.